# Questions About "Shares" in a Claude API Latency Report

*Background: a measured latency search tests many speed changes to a Claude API workload against an eval. It ends with two results, the best at no more than today's cost per task and the best within an agreed cost limit. The baseline is the current setup.*

**What is the number listed beside each change?**
It is the change's share: the movement in seconds, quality and cost per task seen when that one change is taken out of the result and everything else stays.

**My shares sum to more than the total gain. Is that a bug?**
No. Changes interact, so the shares are not expected to add up to the whole gain.

**Does caching get tested this way too?**
Yes. Every kept change is removed once, caching included, in the same passes that run the result.

**How can a model choice be "removed"?**
By returning it to the baseline's value. Model, effort, thinking and fast mode each count as a kept change whenever the result differs from the baseline on that setting.

**One change shows a ratio with a label in place of a share. Why?**
The search ended before that change was removed. The report gives the ratio from the change's own measurement and says so, because no further runs are billed merely to complete a table.

**What else sits above the shares?**
A side-by-side view of both results, their ties and the baseline: seconds at the chosen percentile, the second wait (another latency measure) if there is one, quality, cost per task and the number of full passes.

**What if the baseline is both results?**
Then the finding is "no changes recommended".